**What shapes Claude's decision about a channel message**

Recent messages in the channel, the channel's memory, and instructions set by an admin or saved at a member's request together determine how Claude Tag treats each message it reads. It reads widely: both top-level posts and thread replies, tagged or untagged, in any channel it is a member of, although it can stop reading a channel. This behavior belongs to **Respond automatically**, the option that the **How Claude participates** setting uses by default.